To keep things minimal, the developer of a pottery supplier's glaze-advice agent created it without any tools, then attached a collection of saved kiln notes. The plan was to watch the logs for some dedicated "remembered this" signal.

Both parts need changing. In Claude Managed Agents, a memory store (beta; text documents kept across sessions) is mounted as a directory in the sandbox, and the agent reads and writes it with the standard agent toolset, using the same file tools as for the rest of the filesystem. The toolset is required, so enable it when creating the agent.

For monitoring, memory activity appears in the session's event stream as ordinary `agent.tool_use` and `agent.tool_result` events, belonging to whichever tool touched the mount. On Amazon Bedrock the arrangement differs: the agent uses memory tools that the service runs, not a mounted directory.